The `cma` namespace is where to look for self-hosted Claude Managed Agents sandbox pods on Kubernetes, and the label `anthropic.com/role=sandbox` selects them. This command prints three columns for each pod:

```bash
kubectl -n cma get pods -l anthropic.com/role=sandbox \
  -o custom-columns=NAME:.metadata.name,RUNTIME:.spec.runtimeClassName,NODE:.spec.nodeName
```

`NAME` comes from `.metadata.name`, `RUNTIME` from `.spec.runtimeClassName`, and `NODE` from `.spec.nodeName`. In a setup that uses the standard container runtime, `RUNTIME` reads `runc`.